**`${CLAUDE_PROJECT_DIR}` for absolute script paths**

`${CLAUDE_PROJECT_DIR}` is a Claude Code path placeholder for the project root, and it gives a hook script the absolute path that security practice calls for. Quoting depends on the form of the command hook. In exec form the path needs no quoting, while in shell form it should be wrapped in double quotes. This handler uses the placeholder with no added quotes:

```json
{
  "type": "command",
  "command": "${CLAUDE_PROJECT_DIR}/.claude/hooks/run-tests-async.sh",
  "args": [],
  "async": true
}
```